**Picking a specific terminal notification, or none, in Claude Code**

To have Claude Code send no notification when a task completes or a permission prompt is waiting, the value is `"notifications_disabled"`. For a Kitty desktop notification it is `"kitty"`, and for a Ghostty one it is `"ghostty"`. iTerm2 has two choices: `"iterm2"` for the desktop notification, or `"iterm2_with_bell"` to add the bell. Together with `"auto"` and `"terminal_bell"`, these strings are the values of `preferredNotifChannel`:

```json
{ "preferredNotifChannel": "notifications_disabled" }
```